Search came first and fetch came last when organization-wide web rules reached agent sessions in October 2026. Whether web search was allowed at all took effect on October 6, through the **Allow web search** setting. Limits on web search domains followed eight days later, on October 14. Limits on web fetch domains were announced on October 20. The sessions in question are those of Claude Managed Agents, and all three settings live on the **Capabilities** page of the Claude Console.